**We're building a switch statement for failed resumes on the Claude API. What's the complete set of 400 codes, and is there a case where Claude just begins the turn from scratch without telling us?**

There's no silent restart. With Resumable Messages (beta), a turn that the API can't resume from its token produces an error, and the turn isn't started over. Branch on `error.details.error_code` in the 400 `invalid_request_error` response, which holds one of four values:

- `resumption_request_changed`: the request differs from what the token allows, or `max_tokens` is too low.
- `resumption_token_invalid`: the token is malformed or wasn't issued by Anthropic.
- `resumption_token_unusable`: the token expired, the request is outside its scope, or the API can't use it.
- `resumption_token_required`: the request needed a resumption token and carried none.